# The `compaction` parameter on `POST /v1/messages`

`compaction` is an optional parameter in the Claude API's beta Messages reference. Setting it on `POST /v1/messages` turns the call into a compaction request: the conversation in `messages` is summarized, and the response holds only the resulting `compaction` block, with `stop_reason` set to `"compaction"`. Later requests send that block first in `messages`, where it takes the place of the messages it summarizes. The parameter cannot be combined with `context_management`.